Monthly business reviews, according to Anthropic's Enterprise AI Transformation Guide, should present trend analysis for an AI pilot. The analysis is meant to show whether the pilot's trajectory will meet its success thresholds. The guide says these reviews should also carry early warning indicators, and it gives two examples: declining user engagement after the initial month, and efficiency gains that are plateauing.